A front-end developer named Tomasz wanted Claude Code to navigate to his staging site through an MCP tool without asking, and to keep asking for every other address. He took his allow rule for the tool and added the staging address to it. After that change, even the staging calls were no longer pre-approved.

The added part is a specifier, the piece of a permission rule that narrows it to some calls. A permission update calls it `ruleContent`. In Claude Code, an allow rule for an MCP tool doesn't match any call once a specifier is added to allow only some of the tool's calls. Tomasz should write the allow rule with the tool name alone:

```json
{
  "permissions": {
    "allow": ["mcp__puppeteer__puppeteer_navigate"]
  }
}
```

To block some of the tool's calls instead, Claude Code offers matching by input parameter.